To run a Zoom video session through its whole lifecycle from a React component, an app passes up to six values in a fixed order: the session topic or ID, a JWT authentication token, a display name, a password, an idle timeout and an options object. The password (`sessionPassword`) and the timeout (`sessionIdleTimeoutMins`) are optional. The hook that receives them is `useSession` from `@zoom/videosdk-react`.

```tsx
useSession(
  topic,
  token,
  userName,
  undefined, // no password
  undefined, // default idle timeout
  { disableVideo: false, disableAudio: false }
);
```